**Can one Claude Managed Agents session run with a different `inference_geo` from the one its agent has? And what happens if I leave it out?**

Yes, it can. `inference_geo` is one of the optional keys of the `model` object, alongside `id`, `speed` and `effort`. Create the session with `agent` set to the `agent_with_overrides` form, put `inference_geo` inside the `model` override, and that value is applied.

Leaving it out has an effect too. A `model` override without `inference_geo` clears the agent's pin for that session:

```json
{
  "type": "agent_with_overrides",
  "id": "agent_abc123",
  "model": { "id": "claude-opus-5-6" }
}
```

To keep the pinned value while overriding `model`, restate it in the override. Managed Agents endpoints are in beta and require `anthropic-beta: managed-agents-2026-04-01`.